Priya maintains the internal room booking API for her company's offices and wants staff to book rooms by asking Claude. Her first sketch of an MCP server copies the API one to one: each endpoint becomes its own tool, meaning an operation that Claude can call. Then she reads the requests staff actually make, such as "Find a room for six people at 10 a.m." Answering that takes both the list of rooms and the day's bookings, so with one tool per endpoint Claude would need two tool calls for a single task.

The better design for an MCP server built on an API is one tool for each task people ask Claude to do. Each tool calls every endpoint its task needs. Priya replaces her two lookup tools with a single `find_available_rooms` tool that calls `GET /rooms` and `GET /bookings?day=` itself.